DoorDash set goals for its designers to start shipping code to production. The goals were part of encouraging functions adjacent to engineering to adopt Claude, co-founder Andy Fang said on Office Hours with Boris Cherny. His assessment was mixed on execution and positive on direction: it "didn’t go 100% smoothly," but it was directionally very good, because it forced designers to think about how to get directly embedded into the software development process.